**If our parent organization enables the Compliance API next quarter, it only sees our events from that day forward, right?**

Not for a linked Claude Console organization with Enterprise Frontier Safeguards. Once the parent turns the Compliance API on, activity recording begins for every linked organization, and a key for the parent organization can read your organization's activities, including the ones recorded earlier.

Events that belong to the parent are a separate matter. Your members' sign-ins and group changes, for example, are parent activities, and they aren't recorded at all while the parent's Compliance API is off. Activity that isn't captured during that time can't be recovered later.